`prices` is a map added to an eval's `_state.json` in the `/claude-api build-eval` workflow. It supplies rates for models missing from the full report viewer's built-in price table, and has this shape:

```
prices: {model_id: {in, out}}
```

Eval cost for a Claude app is derived from the model and token usage recorded on each results row, so each model needs a rate. In the cost recipe used for that derivation, prompt cache writes are priced at 1.25× the input rate.